**Does sorting the Compliance API remote session list by last update change how I'm throttled?**

Yes. Listing remote sessions (the ones that run in the cloud) with `order_by=updated_at` brings in a lower limit specific to that order. A request that the shared limit of 600 requests per minute per parent organization lets through is counted against this lower limit as well.

Read the `anthropic-ratelimit-requests-*` headers on these responses with that in mind. If the shared limit or the order's limit refused the request, the headers describe the one that refused it. In any other case they describe whichever of those two has fewer requests left, so the figures may not be the shared budget's.